# Code review: porting a vault credential update to Claude Platform on AWS

A pull request moves a script that calls the beta Update a Credential endpoint from the Claude API to Claude Platform on AWS. The author changed the host and added the workspace header, but kept this line:

```bash
-H "Authorization: Bearer $ANTHROPIC_API_KEY" \
```

**Comment 1: replace the Bearer header.** The AWS form of this request uses SigV4 signing. Three pieces take the place of that line: the `--aws-sigv4` option with `aws:amz:$AWS_REGION:aws-external-anthropic`, the `--user` option joining the access key ID and secret access key with a colon, and an `x-amz-security-token` header holding `$AWS_SESSION_TOKEN`.

**Comment 2: leave the rest alone.** The content type, `anthropic-version: 2026-10-21`, `anthropic-beta: managed-agents-2026-04-01` and the JSON body are identical in the examples for the Claude API, Claude Platform on AWS and Google Cloud (Anthropic managed). What varies is the URL, the authentication and how the workspace is supplied.

Suggested version:

```bash
curl https://aws-external-anthropic.$AWS_REGION.api.aws/v1/vaults/$VAULT_ID/credentials/$CREDENTIAL_ID \
    -H 'Content-Type: application/json' \
    -H 'anthropic-version: 2026-10-21' \
    -H 'anthropic-beta: managed-agents-2026-04-01' \
    --aws-sigv4 "aws:amz:$AWS_REGION:aws-external-anthropic" \
    --user "$AWS_ACCESS_KEY_ID:$AWS_SECRET_ACCESS_KEY" \
    -H "x-amz-security-token: $AWS_SESSION_TOKEN" \
    -H "anthropic-workspace-id: $ANTHROPIC_AWS_WORKSPACE_ID" \
    -d '{"display_name": "Example credential", "metadata": {"environment": "production"}}'
```

**Comment 3: check that the two IDs are not swapped.** The vault ID comes first in the path and the credential ID second. The endpoint's example response helps tell them apart: the credential's `id` is `vcrd_011CZkZEMt8gZan2iYPQfSkw` and its `vault_id` is `vlt_011CZkZDLs7fYzm1hXNPeRjv`. The returned object identifies itself with `"type": "vault_credential"`.